A market-research tool needs its agent to look things up online and then read the pages it finds. The developer is deciding which backend should answer model calls for a self-hosted Claude Managed Agents server.

Two web tools cover this job once web tools are turned on, and their availability depends on the inference provider set in `inference.provider`:

| Tool | Works with |
| --- | --- |
| `web_search` | `anthropic`, `vertex`, `foundry`, `gateway` in the `anthropic-messages` format |
| `web_fetch` | `anthropic`, `foundry`, `gateway` in the `anthropic-messages` format |

To get both tools, the developer picks `anthropic` (the Claude API), `foundry`, or a model gateway whose `format` is `anthropic-messages`. On `vertex`, the agent would have `web_search` but no `web_fetch`. On `bedrock`, or on a gateway in another format, it would have neither tool.